How a refused partial output ended decides what happens when a Claude API retry continues it on a fallback model. If the last piece was the result of a server or MCP tool, thinking remains on for the continuation. With any other ending, such as unfinished text, the text is picked up directly. This is the thinking rule for continued responses in fallback credit redemption, a beta feature.